A field technician sets up a new laptop at a client site with a flaky network. Claude Code opens but warns that no remote policy applies, and the IT administrator, Omar, would prefer that it not run at all in that state.

When the fetch of server-managed settings (Team and Enterprise plans) fails on a first launch with no cached copy, a session that does start runs without them. Endpoint-managed settings, deployed through MDM or a managed settings file, still apply. The warning appears in interactive sessions and in Claude Desktop's Code tab.

Omar can set `forceRemoteSettingsRefresh` in an endpoint-managed source, and Claude Code then exits instead of running. On a Team or Enterprise login saved by the CLI or VS Code extension, Anthropic usually requires the settings before a session starts, so that developer usually can't start one anyway.